A sales coordinator had Claude write a follow-up, opened a reply in Outlook, and pressed Insert. She later asked her help desk what that click reports.

In Claude for M365 in Outlook, pressing Insert on a draft that Claude wrote is counted by a metric sent to Anthropic. From fixed sets of values, it says whether the email being written is HTML or plain text, or that Outlook didn't say, and which Office call put the text in or was refused. In broad ranges, it gives how long before the press Outlook last reported that another item was open, or notes that Outlook hasn't reported one since the add-in loaded. In classic Outlook for Windows, it also gives the range of builds that Office's build number falls in.

Usage events and traces carry none of these labels, although they do include Office's version.